**Is there a ready-made Claude workflow for figuring out where our product is weak against competitors?**

Yes. Claude Academy has a use case called "Competitive teardown and positioning gaps," built on Claude Cowork and aimed at product teams. It is listed as a 10-minute workflow.

You point Claude at a working folder holding your own product material and name the competitors to research. Claude produces two things: a matrix that compares features and positioning across you and those competitors, and a gap brief. Together they answer three questions: where you win, where you are exposed, and what the competitors shipped. Both outputs are written back to the same folder.